**Timeline of a DMCA counter-notice, as the ip-legal takedown skill presents it**

The takedown skill belongs to the ip-legal plugin in Anthropic's claude-for-legal repository. Its counter mode drafts the §512(g)(3) notice that a subscriber sends after a host has removed content.

**At drafting.** The notice carries the subscriber's address block and date, a "Re: Counter-Notification pursuant to 17 U.S.C. §512(g)" line, the four statutory elements numbered or clearly set apart, and a signature line. Its recipient is the service provider's designated DMCA agent, the one that received the original takedown.

**Before the notice leaves.** A warning checklist, called the loud gate, asks the user for four confirmations. The material was removed in response to a §512 notice and not as a terms-of-service (TOS) action. The user believes in good faith that the removal was a mistake or misidentification. The user is prepared to be sued in federal court in the claimant's district, with budget, counsel and risk tolerance all set. An attorney has reviewed the notice before it is sent.

**The 10–14 business days after the counter-notice.** The original sender decides whether to sue. The skill calls the counter-notice the step before litigation, since the content returns unless that sender files suit in this window.

**Outcome one: the claimant sues in time.** The content stays down pending the suit. The gate cites 17 U.S.C. §512(g)(2)(C) for this result.

**Outcome two: the window passes with no suit.** According to the gate, the host must restore the content within 14 business days of the counter-notice.